# How to restore a missing ssh-keygen.exe for Claude Desktop on Windows

Claude Desktop's built-in SSH client needs `ssh-keygen.exe` to check host keys in SSH remote sessions. When the program is missing on Windows, host key verification fails. The problem can also show up as a "Host needs the OpenSSH client" card, with "Host key can't be checked" in the connection test.

1. If you set `sshClientPath`, the setting that names an SSH program, look for `ssh-keygen.exe` beside that program.
2. As the user who runs Claude Desktop, open a new Command Prompt or PowerShell window and run:

   ```text
   where.exe ssh-keygen
   ```
3. If neither step finds it, install Win32-OpenSSH 9.4 or later. Run the command again to confirm that the program is on the user's `PATH`.
4. Quit and reopen Claude Desktop.

## Until you can install Win32-OpenSSH

For the affected devices, set `sshClientPath` to the absolute path of an `ssh.exe` that has `ssh-keygen.exe` beside it, such as the one in Git for Windows. Quit and reopen the app afterward. Three cautions apply:

- Name another client only on devices with one user, never on devices that several users share.
- SSH connections fail on any device where the path doesn't exist.
- With `sshTransport` set to `system-openssh`, that `ssh.exe` carries the connection too, so it must meet the conditions for the Git for Windows client.

## What the app does by itself

A device with no `sshClientPath`, no usable OpenSSH client, and no `ssh-keygen.exe` on the user's `PATH` uses the built-in client regardless of `sshTransport`. From version 6.6395.0, Claude Desktop then runs the `ssh-keygen.exe` that Git for Windows installs in `Program Files\Git\usr\bin`, if one is there.